**Q: I'm setting up our Anthropic organization with Terraform. Is there a resource for the external encryption key our workspaces use, and does it live under each workspace?**

Yes, the resource is `anthropic_external_key` in the Anthropic Terraform provider, which installs from the source address `anthropics/anthropic` and is in public beta. It manages a CMEK external key config, a record that identifies a key held in a KMS provider (AWS, Azure or Google Cloud) and belongs to the caller's organization.

The config does not live under a workspace. Configs are organization-scoped, and workspaces attach to one by referencing it as their `external_key_id`. Since the provider is beta pre-release software, Anthropic notes that there may be breaking changes that require updates to your configuration.